Budget review is coming at a regional hospital network, and the finance analyst assigned to software costs has to explain what the organization gets for its Claude spend in Slack. She can see the cost, but she has had trouble tying it to anything people use.

Anthropic describes the Skills view in Claude Tag analytics, announced as a beta on October 26, 2026, as a way to see "which skills are earning their place in your spend" and to take off the ones that aren't. In Anthropic's words, "Use and spend now sit side by side." The analyst can read how often Claude runs each attached skill against what the organization spends, then recommend removing skills that don't justify their place.